The ThunderPhone connector lets Claude review calls handled by AI phone agents on the ThunderPhone voice AI platform. A review can cover a call's status, transcript, grade and recording link, as well as exports. The connector's tools in this area include `get_call`, `get_call_transcript`, `get_call_grade`, `get_call_audio_url` and `export_calls`.